**Q: Our users run Claude Desktop on a third-party provider, with Sonnet 5.5 in the Claude tab. Long conversations now get compacted sooner. I thought that the window was 1M. Can an admin adjust it?**

It was 1M before. Claude Code 2.1.352 (December 17, 2026) changed auto-compact, the automatic compaction of a long conversation, to use a 500K window. The change applied under these conditions:

- in Claude Desktop's Claude tab
- on third-party providers
- on Sonnet 5.5 and Haiku 5.5

Your setup meets all three, which explains the earlier compaction. Admins can change the window by setting `autoCompactWindow`.